Parallel tool calling is Claude's default behavior in the Messages API. When the tools that Claude wants don't depend on each other, it can request them all in one response, as separate `tool_use` blocks. A September 2026 Claude Academy demo showed this on Claude Sonnet 5 (`claude-sonnet-5`), and results may differ on newer models. Because this is the default, the tool-use loop, meaning the code that runs Claude's tool calls and returns their output, has to handle every call and send a result back for each one.